**No instructions for your deployment tool? Use Helm's**

A team that rolled out its Claude Enterprise MCP tunnel through Kustomize may find check steps written only for Helm and Docker Compose. The Helm version is the one to follow. The same rule covers plain `kubectl apply` and Argo CD: any step lacking tool-specific guidance is done the Helm way. Keep in mind that, absent a note in the step, Helm commands expect `values.yaml` and an install called `mcp-tunnel`, so replace that name if yours differs. Research preview tunnels qualify from release 3.0.0.